**Keeping MCP tool definitions from filling the context window**

Connect a Claude Agent SDK agent to enough Model Context Protocol (MCP) servers and the definitions of all those tools can consume a significant share of its context window. The SDK addresses this by holding definitions back from context, then bringing in just the ones Claude requires on a given turn. The name of this mechanism is tool search, and it is on by default.